**Q: Why would a reviewer object to my pattern match on streaming events in the Anthropic Ruby SDK? I handled every type I know about.**

The likely cause is a missing fallback. In anthropics/anthropic-sdk-ruby, REVIEW.md (the code review instructions) has a part headed "This repository's own rules", for hand-written code. There, reviewers are told to report as Important a Ruby `case … in` on an event, content block or other API value that has no `else` or catch-all arm letting the value through.

The reason given is that an unmatched value raises `NoMatchingPatternError`. Covering every type you know still leaves the match to raise on any other value, so add an `else` or catch-all arm that lets the value through.